An opt-in at AWS might still be needed on Amazon Bedrock after a company agrees to offer zero data retention (ZDR) to its customers under Anthropic's terms. On every cloud platform that serves Claude, acceptance isn't enough to count on ZDR: eligible traffic moves there, and ZDR is relied on, only after the Anthropic account team confirms it's on. Access may require setup by that team beforehand, so the company should reach out to them before it accepts the Platform Zero Data Retention terms.